`claude-api`, the Agent Skill that helps Claude build on Anthropic's platform, has a language list with eight entries: Python, TypeScript, C#, Go, Java, PHP, Ruby and cURL. The list is the same for both surfaces that the skill documents. Each of the eight is covered for the Messages API and also for Claude Managed Agents, which is in beta.